# Questions an AWS administrator asks about EFS customer-owned storage

Enterprise Frontier Safeguards (EFS) is in beta on Claude Platform. With customer-owned storage, a workspace's Sealed Safety Data goes to a bucket in your cloud account. These answers describe an Amazon S3 bucket created by the setup file from the Claude Console.

**Who on our side can reach the contents?**
Anyone in the AWS account with the ability to create IAM roles can read Transcripts and Safety Case files. So can anyone holding wide Amazon S3 and AWS KMS permissions. The same people can delete files and cut Anthropic off from the bucket, which matters when other teams work in the account.

**Who controls the encryption key?**
Your account administers it. The key is single-region, lives in the bucket's account and region, and has rotation on. Neither Anthropic nor the setup's roles are named in the key policy.

**How long do Transcripts stay?**
A lifecycle rule expires them after 28 days and deletes their earlier versions 3 days later. Safety Case summaries get identical treatment.

**Do our responses to Safety Cases disappear on that schedule?**
They don't. Safety Case files other than summaries, your team's responses among them, last 2,555 days, or roughly 7 years. Each earlier version is retained for 2,555 days after it ceases to be the current one.

**We also run Enterprise Frontier Safeguards on Amazon Bedrock. Can one bucket serve both?**
It can't. Keep the Claude Platform bucket apart from the one used for EFS on Amazon Bedrock.